**A guided alternative to manual collector setup for Office agents**

Generating a manifest, registering Entra extension attributes, and standing up a bootstrap endpoint (a JSON endpoint the add-in calls at startup) can all be done by hand when connecting Office agents to a custom OpenTelemetry collector. For direct provider deployments of the Microsoft Office add-in on Amazon Bedrock, Google Vertex AI, or a gateway, the fastest and recommended path is a guided one that arrives with `otlp_endpoint` and `otlp_headers` already wired in. It is the claude-for-msft-365-install plugin for Claude Code, at https://github.com/anthropics/financial-services/tree/main/claude-for-msft-365-install.